Marketing emails that once took several tools and rounds of iteration now get both drafted and coded in one place at Base44, the company behind a natural language app builder. This is an internal, operational use, separate from the app generation that customers see. According to Anthropic's case study, the tool that Base44's internal teams rely on for such work is Claude.